**Webhook signing secret for Inference hooks**

The webhook signing secret is the value that an AI security server uses to verify the signature on each request sent by Inference hooks, the Claude Enterprise feature that asks that server for allow or deny verdicts. Every request is covered, the connection test included. The secret is generated the first time the endpoint is saved in claude.ai and is revealed a single time. Copy it and store it securely before clicking **Next**, because it can't be retrieved afterward and can only be rotated.